**Signed requests from the sandbox are always rejected. What am I missing?**

*My agent in Claude Managed Agents calls an API whose client signs each request using a secret key. The key is a vault environment-variable credential, hosts are allowed, and header and body injection are both on.*

The signing step is the problem, and those settings can't fix it. The sandbox holds an opaque placeholder, and the real secret replaces it only at egress, after the request leaves. A client that computes a signature from the secret, as AWS SigV4 does, runs that computation inside the sandbox and so signs with the placeholder. The service rejects the request.

When vault credentials don't fit, register a custom tool: the agent emits an allowed `agent.custom_tool_use` event, your orchestrator makes the call with the real credential, and it returns `user.custom_tool_result`.